**`@Claude remember for this channel:` in Claude Tag**

The phrase `@Claude remember for this channel:` tells Claude Tag, which runs Claude in Slack, to save what follows to channel memory. Whatever is saved there applies to everyone's threads in that channel, and not only to the threads of the person who sent it. A brand voice rule is one example:

```text
@Claude remember for this channel: headlines use sentence case, "sign up" is the verb and "signup" is the noun, and the product is never called a platform.
```

Short entries are best, since long ones crowd out everything else.